**Do all my Claude API tool definitions now need `eager_input_streaming`? None of mine have it.**

No, the field is optional. A tool definition that leaves it out gets standard buffered streaming: the API holds each parameter value, validates it, and only then streams it back. Setting the field to `true` switches that tool to fine-grained tool streaming, where input arrives unbuffered and unvalidated as Claude generates it.

One exception changes the default. If the request carries the `fine-grained-tool-streaming-2025-05-14` beta header, tools with the field unset are streamed in fine-grained mode. Check your request headers before you assume that an unmarked tool is buffered.